Who holds and reviews an end customer's retained Claude requests on Amazon Bedrock depends on whether the customer uses Enterprise Frontier Safeguards (EFS). When a platform serves a customer without EFS and that customer's requests are retained, both storage and review fall to Amazon. Placing retained prompts and responses in customer-controlled storage instead is what EFS provides.